**Format of the `[claude-code:unrecognized_model]` line**

The `[claude-code:unrecognized_model]` line in Claude Code consists of that prefix, one space, and a one-line JSON object. Two fields are always present. `model` is the model string as configured. `query_source` is the request path that used the model, for example `sdk` for the main conversation of a `-p` run, or a value starting with `agent:` for a subagent. Later versions can add fields, so a script reading stderr should match on the prefix and ignore fields it doesn't expect.

```text
[claude-code:unrecognized_model] {"model":"my-proxy-model","query_source":"sdk"}
```